ChargebackDesk, a Claude marketplace plugin for Stripe chargebacks and disputes, describes three things that its user can do: look at each dispute, collect evidence out of the user's own records, and review the response. The listing treats sending as a separate step that happens on ChargebackDesk's website. In the developer's words, the response "is sent from our website, by your tap or Autopilot", so there are two stated triggers, a tap by the user or a feature named Autopilot.